Ten minutes after working out an erosion lesson with Claude, a fourth-grade teacher asks for versions at three levels and wonders whether he must paste everything again. He should not have to. The science reference of the `k12-lesson-differentiation` skill, part of Claude for Teachers, calls this Scenario A: a lesson produced or discussed earlier in the conversation is to be used directly, and Claude is told not to ask the teacher to share it again.

His colleague opens a fresh conversation and asks for tiered versions without supplying any lesson. That is Scenario C, where the skill tells Claude to ask before proceeding, in these words: "Happy to differentiate. Do you have a specific lesson in mind? You can paste it, share a file, or tell me the grade + topic + standard and I'll work from that."